**Which platform is the odd one out for the Files API?**

*Four platforms support Claude file uploads, and I vaguely recall that one has a gap. Which, and what's missing?*

Microsoft Foundry (hosted on Anthropic), and the gap is Managed Agents. For the Files API, Foundry lists a single entry: the Messages API, Available on all models. You can refer to an uploaded file there by its `file_id` in a `document`, `image` or `container_upload` block of a Messages request.

Foundry has no Files API entry for Managed Agents, where files are mounted in a session's sandbox. The other three platforms list both APIs as Available on all models: the Claude API, Claude Platform on AWS, and Claude Models on Google Cloud (Anthropic managed).